A front-end developer deletes three huge disk images after a command Claude ran fails, and the same warning comes back. The drive also holds thousands of tiny cache files from abandoned projects.

The line in Claude Code's result starts `Nearly out of inodes:`, and it names Claude Code's temporary directory, where Bash and PowerShell output is saved. Each file on a volume takes one inode whatever its size, so the number of files matters and their size doesn't. His three disk images freed only three inodes.

He needs to delete many files on the volume holding that directory, and the old caches are a good candidate. On macOS and Linux he can check free inodes, using the directory his message names:

```bash
df -i /tmp/claude-501
```

Once enough inodes are free, he has Claude run the command again.